**Worked Example: Auditing One Conversation on Claude Haiku 5.5**

A support assistant runs on Claude Haiku 5.5, a model with preserved thinking. On each request the Claude API checks that replayed `thinking` blocks match their prefix, which consists of the system prompt, the tool set and all earlier messages. An engineer lists four events from one long conversation and asks which ones edit that prefix.

*Turn 3: the user presses regenerate.* The compared prefix is unchanged, so this is tier 0, the tier for things that are not edits. The engineer omits it from the report.

*Turn 6: the application moves the conversation to Claude Fable 5.2.* This also goes in tier 0. The API has a model check that is distinct from the prefix check, so switching models is not treated as rewriting the prefix.

*Turn 9: a ticket counter in the system prompt increments.* Here is a real edit, and an accidental one (tier 1). The engineer takes the counter out, since the product gains nothing from re-rendering the system prompt.

*Turn 20: the client summarizes older turns and keeps the last five.* Tail-kept compaction is tier 3 and will repeat in every conversation that gets this long, so the engineer measures the drops first. Adopting the `compact-2026-09-04` beta, which offers on-demand compaction, would turn this step into an append-only one, and it would do the same for background compaction should the team adopt that later.

The report ends up with two causes: a one-time fix at turn 9 and a recurring cost at turn 20 that awaits a decision.